# Questions and answers: Claude Code status line data after a compaction

These answers concern the JSON that Claude Code sends on stdin to a status line script, the shell script that fills the bar at the bottom of Claude Code. The `prompt_cache` fields require Claude Code v2.1.251 or later.

**I ran `/compact` and the cache was rebuilt. Why didn't `prompt_cache.misses` go up?**
A rebuild that follows a compaction or a clearing of old tool results is counted in `expected_rebuilds`. The `misses` counter is for requests whose shortfall in cache reads has no such explanation.

**How large must a shortfall be to count as a miss?**
The request has to re-process more than 5% of what it could have read from cache, and at least 2,000 tokens. Re-processing 1,800 of 30,000 readable tokens is 6% but falls under 2,000 tokens. Re-processing 4,000 of 100,000 clears 2,000 tokens but is only 4%. Neither counts.

**Why is `recache_tokens_if_cold` suddenly `null`?**
That field gives the tokens that the next request re-caches if the cache has gone cold by then. Right after a compaction or a clearing of old tool results it is `null`, and it stays so until the next request records the size of the rewritten conversation.

**Which counter shows how much cache writing came from misses?**
Compare two fields. `cache_write_tokens` covers all tokens written to the cache this session, while `miss_recache_tokens` covers only those written by requests counted as misses. For scale, `requests` gives the number of API requests recorded for the main conversation this session.

**Does compaction affect the context fields too?**
Yes. After `/compact`, `context_window.current_usage` is `null` or all zeros until the next API call, and your script should read either as empty.